**A teammate says the AWS and Google Cloud versions of Claude lock down geography settings identically. Is she right?**

Only halfway. Claude's data residency has two independent settings: workspace geo, for where data is stored at rest and endpoint processing occurs, and inference geo, for where the model runs.

| Platform | Not configurable |
| --- | --- |
| Claude Platform on AWS | Workspace geo |
| Claude Models on Google Cloud (Anthropic managed) | Workspace geo and the workspace's inference geo settings |

Both platforms fix workspace geo, which is the part she has right. The Anthropic-managed Google Cloud offering goes further by also removing configuration of the workspace-level inference geo settings. Data residency through the Messages API is still Available on both platforms, each with its own list of supported models.